**I'm paging through Bedrock memory stores with `created_by_me=true` on the first call. I figured the cursor would remember that filter for later pages. Does it?**

It doesn't. The beta List Memory Stores (Amazon Bedrock) endpoint of the Claude API paginates with an opaque cursor, meaning a token you pass back unchanged. You take `next_page` from one response and send it as the `page` query parameter of the next request. That cursor carries no filters, so you must resend them with every request:

```
GET /anthropic/v1/memory_stores?created_by_me=true
GET /anthropic/v1/memory_stores?created_by_me=true&page=<next_page value>
```

The same applies to the other filters: `include_archived`, `created_at[gte]` and `created_at[lte]`. Stop when `next_page` is `null`.